The Cyber 101 virtual workshop from Anthropic and Tenex, fully titled "Claude for Security Leaders: Cyber 101 Virtual Workshop with Tenex," is introductory. Attendees need neither earlier experience with Claude nor any coding background. It runs in three stages: an overview of the big picture, a live demo of Claude Security, and then hands-on work alongside the hosts. The hands-on stage leaves attendees with a triage workflow, a way of sorting and prioritizing security findings, that they can use with their team the next day.